Marta is building a tutoring tool for a language school. She calls Claude through Amazon Bedrock, and a teacher asks whether she can pull yesterday's practice dialogue back out of the service to show a student. Marta assumed Bedrock kept a record of the exchange somewhere, so she never saved anything herself.

There is nothing on the service side to retrieve. Amazon Bedrock and Claude do not store any messages. The messages Marta's code sends are not kept, the responses Claude returns are not kept, and each API call is completely independent of every other call.

If Marta wants a dialogue to exist after a call finishes, her own application has to hold it. In practice, her code records each student message and each reply from Claude in a list that it maintains, and that list is the conversation history.